**Q: Which PHP SDK version has `claude-opus-5-6`?**

Version 1.24.0 of the Anthropic PHP SDK, released on 2026-12-21, added it. That release added two models, `claude-opus-5-6` and `claude-sonnet-5-6`.

Two other additions came in the same change. One was a new stop reason, `schema_enforcement_failed`, so code that handles each stop reason by name has another value to cover. The other was thinking titles, which were added as a beta feature. A day later, version 1.25.0 (2026-12-22) also added `schema_enforcement_failed` to the beta `stop_details` types.